**Our test suite takes about four minutes, and I sit there waiting every time I tell Claude Code to "run the tests". I assumed it would move slow commands out of the way by itself. What am I missing?**

You have to ask for it explicitly. Claude Code can run long-running commands, such as builds, test suites and dev servers, in the background while you keep working with Claude, but your request needs to say so. Change the wording:

```
run the tests in the background
```

With the suite running, the conversation stays open, so you can follow up right away with something like "while that runs, walk me through the auth module." Those four minutes can go toward planning your next change.